**More time on the same Claude Pro plan**

Already paying for Claude Pro on the web does not make a matching gift redundant. The length of the gift is added on, so the Pro subscription runs longer by exactly that duration. Web Pro subscribers get this result from redeeming a Claude gift subscription at the Pro tier. Those with an active App Store or Google Play subscription can't redeem until it has ended.